**Create a Vault with curl on the Claude API**

`https://api.anthropic.com/v1/vaults` is the Claude API URL for creating a vault, the Managed Agents beta resource that stores credentials for agents during sessions. This curl command creates one named "Example vault" with a single metadata pair, authenticating with the API key as a bearer token:

```bash
curl https://api.anthropic.com/v1/vaults \
    -H 'Content-Type: application/json' \
    -H 'anthropic-version: 2026-10-21' \
    -H 'anthropic-beta: managed-agents-2026-04-01' \
    -H "Authorization: Bearer $ANTHROPIC_API_KEY" \
    -d '{
          "display_name": "Example vault",
          "metadata": {
            "environment": "production"
          }
        }'
```